A reviewer reading a Cowork transcript can see which tool calls Claude made and what came back, but cannot see the definitions of those tools or any thinking blocks. It makes no difference whether the session ran locally on the user's machine or remotely in the cloud. Every session transcript that the Compliance API returns, from either its local or its remote session endpoints, omits those two kinds of content.